An engineer at a greenhouse-automation company is filling in the Console form to run an agent every morning on a self-hosted environment. She wants the agent to keep notes about each greenhouse between runs, but the form shows no option for a memory store, and she starts to assume the combination is unsupported.

It is supported. In Claude Managed Agents, a scheduled deployment (an agent run on a recurring cron schedule) that targets a self-hosted environment can attach `memory_store` resources, with an SDK worker required. The Console deployment form just doesn't offer memory stores for self-hosted environments.

The way to attach them is through the API or an SDK. Deployments are created at `https://api.anthropic.com/v1/deployments` or, in Python, with `client.beta.deployments.create(...)`. Raw HTTP requests need the `managed-agents-2026-04-01` beta header, and the SDK sets it automatically for `client.beta.deployments.*` calls.